Custom `RequestInit` settings can apply to a whole client in the Anthropic TypeScript SDK (`@anthropic-ai/sdk`) or to one request, and the per-request version wins over the client's. Neither approach requires overriding the `fetch` function. Runtime-specific proxy settings are passed the same way, as this Bun example shows. In every case the object that carries the settings is `fetchOptions`.

```typescript
// Bun
const client = new Anthropic({
  fetchOptions: {
    proxy: "http://localhost:8888"
  }
});
```